**Q: So I've got a Python list of questions I want to batch to Claude. When the answers come back, how will I tell which one goes with which question?**

Label every request with its own `custom_id`. With the Message Batches API, each result carries that label back as `result.custom_id`. The Claude Cookbook's batch processing tutorial (October 8, 2024) generates the labels in a list comprehension over `enumerate(questions)`:

```python
questions = [
    "What is a pick and roll in basketball?",
    "Why do leaves change color in autumn?",
]

batch_requests = [
    {
        "custom_id": f"question-{i}",
        "params": {
            "model": "claude-sonnet-5-5",
            "max_tokens": 1024,
            "messages": [{"role": "user", "content": question}],
        },
    }
    for i, question in enumerate(questions)
]
```

Once the batch has ended, loop over the Python SDK's beta call `client.beta.messages.batches.results(batch_id)`. A result whose `custom_id` is `question-1` belongs to `questions[1]`.